Matching log lines by timestamp has eaten an SRE's morning at an online retailer. One employee's connector sign-in failed, and he is trying to guess which entry in the identity provider's logs belongs to that attempt.

An exact key exists in Claude's Compliance API. `GET /v1/compliance/activities` returns `mcp_server_managed_auth_token_exchanged` for a user's attempt to get an MCP server access token through enterprise managed authorization (auto-connect). Its optional `assertion_jti` field is the JWT ID of the identity assertion presented to the authorization server, meant for cross-reference with the logs of the identity provider or the authorization server. It has a value only when an assertion was issued.

A second optional field, `authorization_server_issuer`, is the issuer identifier of the authorization server that the exchange was attempted against. It tells him whose logs to search for that JWT ID.